# Zoom for Claude: What the Connector Is For

Zoom for Claude is a connector listed in the Claude marketplace, where an "Add to Claude" link accompanies it. Its listing sums up the purpose in one line: "Search, recap, and act on your Zoom meetings." Those three verbs are a useful way to organize what the connector offers.

**Search.** Users look through their Zoom meetings in natural language, meaning ordinary sentences. The search can also go inside a single recording. According to the listing, a user can ask a question and quickly locate the exact moment when a topic came up in a recorded meeting.

**Recap.** The connector retrieves what the listing calls meeting assets, which are the materials attached to a meeting. The examples it gives are AI summaries, docs, recordings, and whiteboards. Someone who missed a planning call, for instance, could find the meeting by describing it and then pull up its AI summary and whiteboard.

**Act.** The connector is not limited to looking back at past meetings. Among its tools, the named operations that it makes available in Claude, four concern managing meetings themselves:

- `meeting_create`
- `meeting_update`
- `meeting_delete`
- `in_meeting_control`

The first three names cover creating, updating, and deleting a meeting, and the fourth refers to control within a meeting. The marketplace listing gives these tools by name only and does not describe their parameters.